A workspace in a Claude Console organization is the place where a request to Claude runs. Each request runs in one workspace, and the files and batches that the request creates stay in that workspace. For example, in an organization with one workspace per team, a batch created by a request in a team's workspace remains in that team's workspace.